/close-month, a skill in the Claude for Small Business plugin, ends by producing a close packet. The packet has two parts: a reconciliation spreadsheet in which every transaction is either matched or flagged, and a one-page summary in plain English that can be forwarded to an accountant. Claude's role stops at preparing the reconciliation. Deciding what to change in the books remains with the user and their accountant.